**Q: What does "Start a thread session for every top-level message" correspond to in the API, and what does Claude do with it?**

That claude.ai label is the `thread` reply mode of Claude Tag, written as `{"type": "thread"}` in a channel's `reply_mode` setting. The Claude Tag API is in beta and open to Claude Enterprise organizations only.

With this mode stored, a new top-level message from a workspace member causes Claude to start a session in a thread under that message. The label says "every", but some messages don't start a session. Availability is limited as well: your organization might not have the mode, and it's never offered in code channels, channels shared with another organization or across workspaces, or channels where Claude hasn't been used.